**Annotated example: sending one prompt to three Claude models with the Python SDK**

A developer who wants to compare replies can loop over model names and keep the rest of the request fixed. This script uses Anthropic's Python SDK with the Messages API, the Claude Platform interface for direct model prompting, on the Claude API.

```python
import anthropic

for model in ["claude-opus-5-6", "claude-sonnet-5-6", "claude-haiku-5-5"]:
    message = anthropic.Anthropic().messages.create(
        model=model,
        max_tokens=1024,
        messages=[{"role": "user", "content": "Hello, Claude"}],
    )
    print(message)
```

**The model list.** The loop has no check for whether a model supports the Messages API, and it needs none. Support is expressed with one status, "Available", and that status covers all Claude models. `claude-opus-5-6`, `claude-sonnet-5-6` and `claude-haiku-5-5` are among the supported models.

**The platform.** The script is written for the Claude API, but the availability statement is wider. Seven platforms share the same entry: the Claude API, Amazon Bedrock, Amazon Bedrock (bedrock-runtime), Claude Platform on AWS, Claude Models on Google Cloud (Anthropic managed), Claude Models on Google Cloud (Google managed) and Microsoft Foundry. None of them has a different status or a shorter model list for this API.

**The endpoint.** The Messages API's data handling terms apply to `/v1/messages`, the only endpoint listed for them. It is eligible for HIPAA readiness, HIPAA being the US health information law. It is also eligible for zero data retention, with one qualification that a loop over models makes relevant: restrictions apply to the group that Anthropic calls Covered Models. That a model answers the request shows that it is available, which is a separate matter from whether those restrictions apply to it.